**Does "promptable or not" decide whether the data retention exemption covers a product we sell?**

It makes no difference to the exemption. A promptable offering is a product whose outside users prompt Claude and get open-ended responses. A product for people outside your company counts as **Customer use** with or without that trait, and **Customer use** is outside the exemption, which otherwise lets an organization with Legacy zero data retention (Legacy ZDR) run supported Covered Models (models that require data retention) under it.

Watch the timing. After the product's organization receives the **Customer use** setting during Finish setup, the last step of the application for Enterprise Frontier Safeguards (in beta), you can't undo that setting yourself. Decide how the product will get Covered Models under Legacy ZDR before you reach that step.